The night shift at a school-bus routing company needs a short runbook for the times when its self-hosted Claude Managed Agents server misbehaves after a configuration edit. The first step is the server log, which shows a message for each known settings error, and it should be searched before any restart.

```
# Docker Compose
docker compose logs migrate cma-server

# Kubernetes
kubectl -n cma-server logs -l anthropic.com/role=server --tail=-1 --prefix
```

The engineer on duty searches for messages that contain known text, such as `a key is written twice` or `console.url carries a path`. When email is the suspect, the `check-mail` command is a second place to look, since it also shows the mail errors. The last line of the runbook is the restart: after a setting is fixed, the server has to be restarted.